**Restoring Claude in Slack channels without redoing configuration**

Bundles, custom instructions and other values saved on the Claude Tag **Slack** page, workspace pages and channel pages don't need to be re-entered after a pause. On the Team plan they take effect again as soon as an admin turns on **Respond in channels** on the **Slack** page. If `@Claude` remains silent in one workspace and its channels afterward, that workspace may have been turned off on its own, a state this switch doesn't override.